**Does the `write` tool in Managed Agents append to a file, or replace it?**

It replaces it. In the beta Claude Managed Agents API, the `write` tool in the `agent_toolset_20260401` toolset overwrites the file with the entire contents it is given. Its input type is `BetaManagedAgentsAgentToolset20260401WriteInput`, which has two string fields: `file_path` names the file, and `content` holds the full text that the file will contain afterward.

```json
{
  "file_path": "notes.txt",
  "content": "First line\nSecond line\n"
}
```

For a targeted change, the same toolset has an `edit` tool, which performs a string replacement in the named file using `old_string` and `new_string`.